An agent that Bruno wrote for warehouse reports stopped mid-reply. He edited a value in place, handed it to `set_messages_params()` on his tool runner and continued, yet the resumed request still used the arguments of the call that had stopped.

Bruno is using a message thread, a beta feature of the Anthropic Python SDK that keeps the conversation on the server, with `resumption` enabled under the `resumption-2026-10-08` beta. When a reply stops early, that call's arguments carry over to the resume. `set_messages_params()` doesn't replace them when a value was edited in place, or when it is given the thread's own value.

The method to use is `thread.update()`, and that holds when a tool runner, the helper that runs the tool loop, is driving the thread. The API rejects a resume that changes most request fields, so not every change will be accepted.